**I'm a CEO with no engineering background, and a friend told me Canto's chief says leaders should build something themselves before anything else. Did he really say that?**

He did. When Anthropic asked Wain Kellum, CEO of the digital asset management company Canto, where another CEO should begin, his first advice was: "Start by becoming a builder yourself, because you can't lead a change you haven't felt." Kellum is a non-engineer and followed that advice himself. He started with a simple app and then pursued a version for the Apple App Store with Apple Health integration, using Claude Design, Claude Code, and a browser sidebar along the way. The advice comes from Anthropic's "Voice of the CEO" interview.